`config/mcp-proxy.yaml` holds the proxy's routes in a Docker Compose install of a Claude Enterprise MCP tunnel, and it's the file to edit when the proxy logs `no route for host`. Open `config/tunnel-client.yaml`, read the names under `servers`, and add a route to `config/mcp-proxy.yaml` for each of them. Apply the change once the edit is saved.